An IT administrator at a university is building an inventory from Terraform state. One entry for a Slack channel that uses Claude Tag shows a workspace value beginning with four lowercase letters and an underscore, while he expected something beginning with a capital T.

He is looking at `slack_workspace_id`. The Anthropic Terraform provider (public beta) has a resource named `anthropic_beta_claude_tag_slack_channel` for a Slack channel set up for Claude Tag. Within it, `sources.reply_mode.slack_workspace` exposes that one field, a read-only string holding the workspace's identifier, and it starts with `slws_`. The full path is `sources.reply_mode.slack_workspace.slack_workspace_id`.

The capital-T form he had in mind belongs to a different field. Slack's own identifier for a workspace is called `workspace_id` in this resource and looks like `T0123ABCD`. His inventory can keep the two in separate columns: `slws_` values from `slack_workspace_id`, and `T` values from `workspace_id`.